**Help Improve Claude turned off: effect on new activity**

With "Help Improve Claude", the model training setting for consumer plans such as Claude Free, Pro and Max, switched off, Anthropic does not use any new chats or coding sessions for future model training. One exception remains. If Anthropic's safety classifiers flag a conversation, it may still be used for trust and safety purposes: improving internal trust and safety models, detecting harmful content, enforcing policies, or advancing safety research.